**Is there an API that tells me how many artifacts our organization makes in Claude each day?**

Yes. The Claude API's Get Artifact Activity endpoint, `GET /v1/organizations/analytics/artifacts`, reports artifact creation for one day at a time. Results are broken out by MIME type, and you receive the organization's full cube of `artifact_type` and `is_shared` combinations. In other words, each row is a bucket for one artifact type and one sharing state. The API key you call it with must have the `read:analytics` scope.

```bash
curl -G https://api.anthropic.com/v1/organizations/analytics/artifacts \
    -H 'anthropic-version: 2026-10-21' \
    -H "Authorization: Bearer $ANTHROPIC_API_KEY" \
    -d 'date=2026-09-01'
```